**Context editing as a cost lever**

Context editing is one of the token-hygiene levers on Claude Platform, the group aimed at trimming unneeded tokens to cut spend without lowering output quality. It comes with a caveat: a saving is not guaranteed. Anthropic measured it on two runs. On the short run it cost more than it saved, and on the long run it changed nothing. Measure it on your own workload before counting on it.